**Q: I've piled up a lot of skills in Claude Code, and the ones I rarely use stopped triggering. Does it drop skills past some limit?**

It drops descriptions, never names. Claude Code loads a listing of skill names and descriptions into context so that Claude knows what's available. That listing has a character budget that scales at 1% of the model's context window.

Every skill name always stays in the listing. When the text overflows the budget, Claude Code removes descriptions, beginning with the skills you invoke least, so your most-used skills keep their full text. A skill without its description loses the keywords Claude needs to match a request, which would explain what you're seeing.